`response.content` in the Anthropic Python SDK is a list of blocks, and a `match` on `block.type` separates thinking summaries from answer text. Position is unreliable, because `thinking` blocks may come before `text` blocks or be missing altogether. This call to Claude Opus 5.6 uses adaptive thinking and asks for summaries:

```python
import anthropic

client = anthropic.Anthropic()

response = client.messages.create(
    model="claude-opus-5-6",
    max_tokens=16000,
    thinking={"type": "adaptive", "display": "summarized"},
    messages=[{"role": "user", "content": "Design a retry policy for a job queue."}],
)

for block in response.content:
    match block.type:
        case "thinking":
            print(f"Summary: {block.thinking}")
        case "text":
            print(f"Answer: {block.text}")
```